**Get Skill vs Get Version on Claude Platform: difference?**

Both are single-item reads in the Skills API, aimed at different objects.

```
GET /v1/skills/{id}
GET /v1/skills/{id}/versions/{version}
```

The first line is Get Skill. It returns one skill, and the skill's ID is the only value in its path. The second line is Get Version. It returns one version of that skill, and its path needs the skill ID plus the version. Pick Get Skill when your question is about the skill, for example `skill_abc123`, and Get Version when your question is about one particular version of it.